An app that exchanges an authorization code at the token endpoint of `auth.claude.com`, or that reads an error response from it, is working with parts of Claude Platform OAuth (beta) that follow a published specification. The authorization code flow, the token endpoint, and error responses all come under RFC 6749, the OAuth 2.0 standard. Because the service is prerelease, its endpoints, parameters, and behavior can change during the beta.